**Beginner question about Claude Managed Agents: can I set one baseline for the built-in tools and then carve out exceptions?**

Yes, `agent_toolset_20260401` has a field for each job. `default_config`, shaped `{"enabled": bool, "permission_policy": {...}}`, is applied to all tools. The `configs` array then overrides it for tools picked by `name`:

```json
{
  "type": "agent_toolset_20260401",
  "default_config": { "enabled": true, "permission_policy": { "type": "auto" } },
  "configs": [
    { "name": "bash", "permission_policy": { "type": "always_ask" } },
    { "name": "web_fetch", "enabled": false },
    { "name": "web_search", "enabled": false }
  ]
}
```

Here the baseline is server evaluation of each call (`auto`), `bash` always waits for your approval, and both web tools are off. Both fields are optional; `type` is the only one the toolset requires.